**Should I rerun agent creation after this warning?**

*I'm creating my first agent on a self-hosted Claude Managed Agents server from a Markdown file. The output opened with `could not determine the organization and workspace` and a `404`. My instinct is that it failed and I should try again.*

No retry is needed for that message. The `ant` CLI command is:

```bash
ant apply --yes quickstart-agent.md
```

Against your own server, it first prints the `could not determine the organization and workspace` warning with a `404` error, and then it creates the agent described in the file. That order of events is expected on a self-hosted server. To confirm, run `ant beta:agents list` and look for the name from your file, which is `Quickstart agent` in the quickstart.